Is an idle session waiting for you, or did it stop for another reason? In Claude Managed Agents (beta), the answer is in the latest idle event, since the `session.status_idled` webhook is sent for every cause. Request a single event, newest first, filtered by type:

```text
limit: 1
order: desc
types: session.status_idle
```

Filter on the event spelling, which ends in `idle` where the webhook ends in `idled`. You owe the session a response when `stop_reason.type` equals `requires_action`, and the pending events are identified in `stop_reason.event_ids`.